Knowing where an application spends its time is different from knowing why its code is inefficient. Flame graphs and CPU hotspots answer the first question and leave the second open, in Anthropic's assessment. The company makes this point about traditional profiling tools in its article "Optimize code performance quickly" (October 6, 2025), and the examples it gives are Chrome DevTools, New Relic, and Datadog.